**Q: My Claude Desktop MDM profile sets just `egressProxyUrl`. A user's local `egressProxyPacUrl` stopped having any effect, though I never touched that key. Why?**

That is intended. Claude Desktop takes each key that a managed profile sets from the profile alone and ignores values for it from any other source. Some keys also make the app take related keys from the profile alone, because another source's value for a related key could undo what the profile sets. The proxy pair shows why: a local `egressProxyPacUrl` would otherwise take precedence over the profile's proxy. With `egressProxyUrl` in the profile, Claude Desktop therefore ignores the local `egressProxyPacUrl`. Before version 18.19841.0, most app-behavior keys like these formed one group instead.